Bond and swap work, currency and macro work, and stock and option work each have their own group of workflows in one Claude marketplace plugin. Equity Research and Option Volatility sit under Equities & Derivatives, while FX Carry Trade and Macro & Rates Dashboard sit under FX & Macro. The largest group, Fixed Income & Rates, covers Bond Relative Value, Swap Curve Strategy, Bond Futures Basis and Portfolio Review. These three areas make up the layout of the LSEG plugin for Claude.